**Q: Latency, cost, refusals, length... which of these do I track in an eval for my Claude app? All of them?**

Choose them by what matters for your product. When you start designing the grading, go through the side-channel metrics (per-case measurements other than output quality) and ask which ones count for the flow under test. The candidates are output length, tool-call count, refusals, hitting `max_tokens`, format adherence, cost and latency.

In the same pass, identify any hard product ceiling. A requirement such as "must answer in under 10 s" is one, and it tells you that latency belongs on your list. The `/claude-api build-eval` workflow raises both questions at the start of its grading step, before a grading method is proposed.